**Which output formats can an owner pick during Small Business plugin onboarding, and how is the choice recorded?**

The seventh interview question in the `smb-onboard` checklist, part of Anthropic's Small Business plugin, runs Step 4 of the `brand-style` skill, which is a six-way multiple choice. The options are visual artifacts (the default), Word docs, markdown, Notion pages, Canva Docs, or best for the skill. Claude stores the answer verbatim as one of six values: `visual artifacts`, `docx`, `md`, `notion`, `canva` or `best for skill`. An owner who chooses Word docs is recorded as `docx`, and one who chooses markdown as `md`.